**`OTEL_LOG_TOOL_CONTENT` with Code Mode**

`OTEL_LOG_TOOL_CONTENT` should stay unset when your OpenTelemetry backend shouldn't receive what tool calls from Code Mode code return. Code Mode is Claude Code's experimental feature in which Claude writes JavaScript to make tool calls, and that code can read far more than it shows Claude. Leaving this one variable unset is not enough. Four others can each send parts of the same output, so leave them unset too:

- `OTEL_LOG_TOOL_DETAILS`
- `OTEL_LOG_RAW_API_BODIES`
- `OTEL_LOG_ASSISTANT_RESPONSES`
- `OTEL_LOG_USER_PROMPTS`